**Running a TypeScript callback before Bash commands**

For a TypeScript agent on the Claude Agent SDK to call your function when the Bash tool is requested, pair the function with the pattern `"Bash"` in a plain object and place that object in an array under `PreToolUse`. The whole structure is the `hooks` field of the options handed to `query()`. Here the callback returns an empty object, which makes no decision and leaves normal permissions in effect.

```typescript
import { query, HookCallback } from "@anthropic-ai/claude-agent-sdk";

const myCallback: HookCallback = async (input, toolUseID, { signal }) => {
  return {};
};

for await (const message of query({
  prompt: "Your prompt",
  options: {
    hooks: {
      PreToolUse: [{ matcher: "Bash", hooks: [myCallback] }]
    }
  }
})) {
  console.log(message);
}
```